Priya, a platform engineer, is bringing up her company's first relay for Claude Code session traffic. Her launch script exits at once with status 2 and the message `invalid setting: SELF_HOSTED_AGENT_PROXY_CA_FILE: required`.

She is running the self-hosted Agent Proxy, which reads its settings from environment variables when it starts. `SELF_HOSTED_AGENT_PROXY_CA_FILE` is required: it holds the path of the PEM file for the interception certificate authority (CA). The Agent Proxy key file needs no setting if it sits at `/etc/agent-proxy/agent-proxy-key`, the default that `run` gives to `SELF_HOSTED_AGENT_PROXY_KEY_FILE`. Priya stores hers elsewhere, so she sets both:

```bash
export SELF_HOSTED_AGENT_PROXY_CA_FILE=/srv/proxy/ca.pem
export SELF_HOSTED_AGENT_PROXY_KEY_FILE=/srv/proxy/agent-proxy-key
export SELF_HOSTED_AGENT_PROXY_LISTEN_ADDR=127.0.0.1:8080
claude self-hosted-agent-proxy run
```

The loopback address is there because any other listener address needs TLS. The proxy's account must be able to read both files.